Calling `final_message()` straight after opening an accumulating stream is a supported pattern in the Claude API Rust SDK. An accumulating stream is one created with `accumulate()` before `.await`, so it builds the final message itself. If the complete message is all that the program needs, the `try_next()` loop can be left out.

```rust
let mut stream = client.messages().create_stream(params).accumulate().await?;
let message = stream.final_message().await?;
println!("\n{} output tokens", message.usage.output_tokens);
```

No individual event is handled in this code, and `message` still holds the full response with its usage.